`anthropic_telemetry_destination`, a resource of the Anthropic Terraform provider, describes an OpenTelemetry destination and exposes six read-only attributes. `id` is the destination's unique ID, in the form `tdst_...`. `created_at` and `updated_at` are timestamps, `state` shows whether the destination receives deliveries, and `delivery_health` holds the most recent delivery results. `header_names` is a list of strings with the names of the registered request headers. It carries names only, because header values are write-only and are never returned.